**The shape of a forecast result**

A forecast from the example MCP (Model Context Protocol) weather server reports the location as two numbers, `latitude` and `longitude`, followed by a `periods` list that begins with the soonest period. Every period carries a `name`, a `temperature`, a `temperature_unit`, a `wind_speed`, a `wind_direction` and a `detailed_forecast`. Only the temperature is numeric, and zod restricts it to integers:

```typescript
temperature: z.number().int(),
temperature_unit: z.string(),
```

In the TypeScript MCP SDK implementation (2.0.0 or higher), this structure is named `forecastOutputSchema` and serves as the output schema of the `get_forecast` tool.